**Managed computers where some sessions go unreported**

Gareth manages laptops for a consultancy, and their managed settings name his organization. Two consultants run Claude Code in the terminal without the connection from the Enterprise Admin Console. One appears in the organization's OpenTelemetry collector, and the other doesn't.

The difference is the credential. On such a computer, a session that doesn't use the connection and can use a claude.ai login or `CLAUDE_CODE_OAUTH_TOKEN` for its model requests sends nothing to the organization's collector. A collector named in the computer's managed settings gets nothing from it either. A session that uses a cloud provider the developer set up, or a saved Claude Console key, does send to the organization's collector.

Versions matter when Gareth reads older data: in Claude Code 2.1.331 to 2.1.333, a session that could use that login or token also sent to the organization's collector.